Game masters store campaign notes in a tabletop role-playing app, and some notes run very long. To guess how large a prompt will be, the developer divides the character count by a fixed number and hopes the estimate is close.

Token counting replaces the guess. Tokens are the unit in which the Claude API reports usage, and the Anthropic Python SDK can count them before a request is made. Call `client.messages.count_tokens()` with the `model` and the `messages` you plan to send, then read `input_tokens` on the result.

```python
from anthropic import Anthropic

client = Anthropic()

count = client.messages.count_tokens(
    model="claude-opus-5-6",
    messages=[{"role": "user", "content": "Hello, world"}],
)
print(count.input_tokens)  # 10
```

In this example, a single user message reading "Hello, world" with `claude-opus-5-6` counts as `10`. For the app, the campaign notes take the place of that greeting in `content`.